Claude Managed Agents, Anthropic's hosted harness for long-running, asynchronous agent work, is not eligible for Zero Data Retention (ZDR) or for HIPAA coverage under a BAA. The reason is that the product is stateful by design: a session, which is one running agent instance, holds its conversation history and sandbox state. Users can delete sessions and files at any time, but the product as a whole remains outside ZDR and HIPAA eligibility.